Claude Science, Anthropic's agentic research app, covers six workflow archetypes that fill a biologist's day: literature review, experiment planning, data management, data analysis, figure generation and scientific writing. Its starting thesis is to remove the toil between these workflows. By toil Anthropic means the database schemas, format conversions and package interop that sit between a question and its answer. The design decisions and the interpretation stay with the scientist.